**`BetaManagedAgentsMemory`**

`BetaManagedAgentsMemory` is the object that represents a memory in the Claude API's beta memory stores. A memory is a text document located at a path inside a memory store. Although the path says where the document sits, operations on a single memory use its ID: you pass the ID to retrieve, update or delete it. That ID, of the form `mem_...`, is stable, so it stays the same after the memory's path changes.